**The Bedrock client in Anthropic Ruby SDK 2.22.0**

The Bedrock client of the Anthropic Ruby SDK, used with Amazon Bedrock, gained support for token counting in version 2.22.0, released on 2026-12-16. That version carried a second Amazon Bedrock change at the API level: it added two caller types, one for an IAM user and one for a root user.